A screenwriting app routes outlining to Claude Fable 5.2 and scene polishing to Claude Opus 5.6, sending the whole conversation each time. Studios want to connect it through their own cloud accounts, so the developer must say which platforms list both models for carrying reasoning across turns.

This is preserved thinking: it determines which thinking blocks from earlier turns a model can use. Both models are listed on the Claude API, Claude Platform on AWS, Amazon Bedrock (bedrock-runtime), both Claude Models on Google Cloud offerings, and Microsoft Foundry (hosted on Anthropic). The two exceptions are Amazon Bedrock, which is distinct from bedrock-runtime, and Microsoft Foundry (hosted on Azure).

Direction matters for this router too. Claude Opus 5.6 reads Claude Fable 5.2's blocks, but Claude Fable 5.2 can't read Claude Opus 5.6's. An unreadable block is dropped for that request without an error and isn't billed.